Mariam had just taken over administration of her company's Claude API organization, and a colleague asked her a simple question: how do we control which of our people an internal plugin is meant for? She needed to know where that control lives.

It lives in the Installation Settings resource of the Claude API's organization plugin endpoints. An organization-owned Plugin's installation settings say which members the Plugin is for. The resource has three endpoints under `/v1/organizations/plugins/{plugin_id}/installation_settings`, one each to list, set and remove:

```
GET    /v1/organizations/plugins/{plugin_id}/installation_settings
POST   /v1/organizations/plugins/{plugin_id}/installation_settings/{target}
DELETE /v1/organizations/plugins/{plugin_id}/installation_settings/{target}
```

With `GET`, Mariam can see the settings that exist. `POST` sets or changes a setting, and `DELETE` removes the Plugin's own setting. Both of those calls act either on the whole organization or on one RBAC Group.